**`helm upgrade` on each sandbox chart release starts the dispatcher**

`helm upgrade`, run on every release of the sandbox chart, starts that release's dispatcher after a self-hosted Claude Managed Agents restore on Kubernetes and applies the workspace retention of `0`. Don't scale the dispatcher up beforehand, and avoid `helm rollback`, which can raise the value again. If the upgrade stops on a conflict over `.spec.replicas` alone, repeat it with `--force-conflicts`. The Docker Compose equivalent follows; `docker compose start` keeps the old value.

```
docker compose up --build -d
```